The tunnel stack for Claude Enterprise MCP (Model Context Protocol) tunnels runs in the customer's network, and one deployment of it in a cluster or on a host is called an install. A typical install contains:

* `tunnel-client`, which uses a connect token to open outbound connections to Anthropic.
* `mcp-proxy`, which looks at the hostname of each request and matches it to a route leading to an MCP server.
* `setup`, which manages the proxy's certificate.